**My understanding is that CREparser Deal Review looks at one property at a time, so it can't tell me which leases across our whole portfolio need landlord consent for a merger. Correct?**

That's mistaken. CREparser Deal Review, a connector in the Claude marketplace, runs what its listing calls consent sweeps across a portfolio. A consent sweep identifies which leases need the landlord's consent for a given event, and the listing names three such events: an asset sale, a merger or a change of control. A merger is therefore one of the cases it is described as covering, and the sweep works over a portfolio of leases instead of a single one.